The query plan in the S&P Global plugin's Sales/BD (business development) tear sheet reference tells Claude to begin with three queries and to follow up if the results are incomplete. Query 1 requests the company profile and financials for the last 2 fiscal years, and it supplies the Header, Company Overview and Financial Snapshot. Query 2 covers strategy and the most recent earnings call, and it supplies Strategic Priorities. Query 3 covers relationships and news, and it supplies Key Relationships and Recent News.